Agent Skills should be tested on every Claude model that an organization uses, whether from the Haiku, Sonnet, or Opus families. The reason is that a Skill's effectiveness varies by model. A Skill is a directory with a `SKILL.md` file and any bundled files that instructs Claude in a workflow, and enterprises should make this cross-model testing a requirement of its evaluation before production deployment.